**Q: Legora aOS™ is just a tool for one step of legal work, like reviewing contracts, right?**

No, Legora's listing on the Claude Marketplace describes something broader. It calls Legora aOS™ "the agentic operating system for legal work" and says it is used to run entire matters end-to-end. The listing gives three dimensions for that scope: across jurisdictions, across languages, and across every stage of legal work. Contract review does appear among the things the listing says users can do with Legora, but it is one of four, alongside legal research, due diligence and drafting. Legora itself is listed as a legal work platform powered by Claude.